**Q: Why would the privacy-legal dpa-review skill bother reading an old DPA review for the same company? The new contract is what matters.**

The dpa-review skill in Anthropic's claude-for-legal repository checks earlier reviews of a Data Processing Agreement (DPA) for the same counterparty because those reviews set expectations. They record what was acceptable, what was flagged and what was settled. In the skill's words, "A fresh review that silently contradicts the earlier one erodes trust in the work product." For that reason, prior `dpa-review` outputs are among the items it has Claude scan for in the outputs folder before starting a new review.